**What ends up in the copied prompt after a document review**

Only approved suggestions and user comments drive the prompt that a reviewer copies after critiquing a document. Accepted changes go under Approved Improvements. Items that were not approved but carry a comment go under Additional Feedback, and the Rejected group is present purely as context. Pressing the copy button displays "Copied!". These rules describe the prompt output area of the document-critique template, one of the templates in the playground plugin from Anthropic's claude-plugins-official repository.